**Q: The agent said it saved a file, the session went idle, and my listing came back without it. Did the write fail?**

Not necessarily. In Claude Managed Agents (beta), files can take a few seconds to be listed after a session goes idle, so a listing made right at the idle event may be missing one. Wait briefly and retry the same call. In C#:

```csharp
var files = await client.Beta.Files.List(new() { ScopeID = session.ID, Betas = ["managed-agents-2026-04-01"] });
```

Build that retry into any client that downloads results as soon as a turn ends. If the file still doesn't appear, check where the agent saved it, since this session-scoped listing is how you retrieve what was written to `/mnt/session/outputs/`.